**`thread_limit_error` ended my run. My dashboard counted more than 1,000 threads, though, so what is the real limit?**

Your count can be correct. In Claude Managed Agents (beta), a dynamic workflow run has a limit of 1,000 threads over its whole life, which is separate from the limit on threads working at once. A run that goes over the server's limit ends with `result.error.type: "thread_limit_error"`. However, the number of threads belonging to a run might still pass 1,000, so the figure is not a hard ceiling. Don't write an assertion or size a buffer on the assumption that a run never has more. Detect the failure from the error type instead of from your own tally. The limit is server-set and not configurable.